Where does an asynchronous, half-price group of Claude API requests get sent? Over plain HTTP, it goes in a POST to the path `/v1/messages/batches`. A Python developer using Anthropic's SDK doesn't type that path: after building a client with `client = anthropic.Anthropic()`, the developer calls methods under `client.messages.batches`. Both routes lead to the same feature, the Message Batches API, whose endpoint is written in full as `POST /v1/messages/batches`.